You can learn whether a database backup of self-hosted Claude Managed Agents is loadable without taking the deployment down. Give the backup a separate database, load it there, and watch for errors. An error-free load means that the backup has passed. That temporary database takes your database's name plus the suffix `_restored`, and you drop it when the test ends.